Confirming a tool call, returning a tool's result, returning a custom tool's result and interrupting the agent all deal with work that a Claude Managed Agents session already has in progress. None of them begins new work. The matching event types are `user.tool_confirmation`, `user.tool_result`, `user.custom_tool_result` and `user.interrupt`, and `user.message` is not among them. As a group, these four are called settle events.